Web-based VR/MR apps for Quest Browser are the use case for one of the agent skills in the Meta VR plugin, a listing in the Claude marketplace. That skill relies on the Immersive Web SDK (IWSDK) to build WebXR experiences for Meta VR and Horizon OS, and its topics are spatial UI, Three.js integration and ECS architecture. In the plugin it appears under the name `hz-iwsdk-webxr`.